`web_search`, `web_fetch`, `code_execution` and `tool_search` are the server-executed tools of the Claude API. For each of them, Anthropic runs the code. The developer's part is to enable the tool in the request, and the server handles everything else. The application never constructs a `tool_result` block, the block that returns the output of a client-executed tool, for any of these four.